**Sorting an inventory of workspaces for EFS**

*I've got four workspaces: Default, one on Legacy ZDR, one linked to a single customer, and an ordinary shared one. Which can have Enterprise Frontier Safeguards (EFS)?*

Each of the four is treated differently:

- **Default Workspace:** it is excluded from the steps that turn on EFS in an existing workspace.
- **Legacy zero data retention (Legacy ZDR):** EFS can't be turned on, so create a new workspace.
- **Linked to one customer:** follow the separate rules for linked workspaces.
- **Ordinary shared workspace:** you can turn on EFS.

If the shared workspace carries traffic, first get its customers' user profiles approved, send their IDs, and move other traffic out, because Anthropic can refuse requests without an approved ID once EFS is on.